Fourteen MCP servers and nine plain API keys: that is the list for a sports-statistics agent that draws on leagues, venues and broadcasters. Its developer assumes each kind of login has its own allowance, so both groups look comfortably small.

The allowance is shared. A vault, the credential store in Claude Managed Agents, holds a maximum of 20 credentials, and that limit applies to all credential types. MCP credentials and `environment_variable` credentials in the same vault count toward the same 20, so these 23 do not fit in one.

The developer can drop integrations the agent does not need, or divide the credentials between two vaults, for example league data in one and broadcast data in the other. The vaults go in `vault_ids` when the session is created, since that field cannot be set by a session update.